**Check tool names before turning on dynamic workflows**

Before enabling dynamic workflows on an existing Claude Managed Agents (beta) agent, review the names of its custom tools and those of every agent in either `predefined_agents` list. One naming conflict blocks two operations with a 400 error: updating the agent that owns the tool, until `tools` is sent without the name, and creating a session whose agent or listed agents own it. Fix it by renaming or deleting the tool within the update that turns workflows on. The conflict is a name starting with the reserved prefix `ant__`.